**Q: Our deal team uses Kira for contract extraction, and I'm forever rewriting the same update for executives and for the working group. Does the corporate-legal plugin help with either?**

It has a skill for each, and both sit in the M&A module of Anthropic's Corporate Counsel Plugin (`corporate-legal`, in claude-for-legal). The deal-team-summary skill produces tiered briefs at three levels: exec, deal lead and working team. The ai-tool-handoff skill provides the Luminance/Kira integration, pairing bulk extraction with a QA (quality assurance) layer. That handoff is optional. If the practice profile at `~/.claude/plugins/config/claude-for-legal/corporate-legal/CLAUDE.md` says no tool is in use, all extraction runs through the plugin's direct skill instead.